**Why a listed skill never reached a Claude Code subagent**

If a skill you meant to preload into a custom subagent is absent from its context, two explanations are worth checking. The skill may not exist or may be disabled, for instance through organization policy; Claude Code then passes over it and records a warning in the debug log. Or the skill may be one Claude cannot invoke, such as the bundled `/verify` or any other skill marked `disable-model-invocation: true`. Preloading through the subagent's `skills` field draws only on skills that Claude is able to invoke.